Failures reported while diagnosing a self-hosted Agent Proxy in Claude Code from a personal login are expected for that login, so the diagnosis belongs under the proxy's own account, invoking its `claude` by full path. A VM adds one condition: if the systemd unit defines `SELF_HOSTED_AGENT_PROXY_KEY_FILE`, that identical path goes to `--key-file <path>`. The command these rules govern is `claude self-hosted-agent-proxy doctor`.